A restaurant-reservation bot never chats freely: every turn must end in a call to its booking function. For tricky group bookings it also asks Claude Opus 4.7 for guidance. The developer is listing what to fix before moving from Claude Sonnet 5 to Claude Sonnet 5.5 (`claude-sonnet-5-5`).

Both habits were among the breaking changes of the September 28, 2026 launch.

First, forced tool use, meaning `tool_choice` of type `any` or `tool`, returned a 400 error on Claude Sonnet 5.5. Requests that set either type have to stop doing so.

Second, the advisor tool, through which another model serves as advisor, rejected three models in that role on Claude Sonnet 5.5: Claude Opus 4.8, Claude Opus 4.7, and Claude Sonnet 5. The bot's Claude Opus 4.7 advisor must be replaced, and neither of the other two can take its place.